A Code Review comment command, such as `@claude review always` or `@claude review stop`, has to sit entirely on one line at the start of the GitHub pull request comment. Other text can follow it, and capitalization makes no difference. If `always` or `stop` is misspelled or lands on a later line, Claude reads the comment as plain `@claude review`, and its managed Code Review service starts a single review instead.